A birdsong-journal app uploads field notes, streams Claude's species write-ups and now and then recovers from a 429 Too Many Requests on the second attempt. Its developer turns on `logLevel: "debug"` in the Anthropic TypeScript SDK, expecting a complete transcript, and finds gaps in all three places.

The gaps are by design. At the `'debug'` level the SDK logs requests and responses with headers and most bodies, but it leaves out these bodies:

- File uploads and downloads, which covers the field notes.
- Streamed responses, which covers the write-ups. The one exception is an event that the SDK can't parse.
- Error responses that the SDK retries, which covers the 429.

To examine that error directly, the developer can set `maxRetries: 0` for a test run. The SDK then throws an `APIError` subclass on the first failure, with `status` and `headers` to inspect.